Fast mode for Claude Opus 4.8 was deprecated as of October 30, 2026, according to the release notes for Claude Desktop v4.16336.0 (2026-11-03). The notes set its removal for November 30, 2026. They also stated what happens after that date: a fast mode request on Opus 4.8 returns an error, and it does not fall back to standard Opus 4.8.